**Q: I audited our Anthropic organizations and none looks right for issuing ZDR enrollment links. What disqualifies one, and who helps if we're stuck?**

A: Three things rule an organization out of creating user profiles and enrollment links when end customers apply to Anthropic for zero data retention (ZDR). It can't fill the role if it has HIPAA readiness, if it isn't on the Claude API, or if it isn't set to **Customer use** in Anthropic's Verification Portal. Any one of these is enough to disqualify it. The organization that serves your end customers is usually the one that does this job, so check it first. If no organization of yours meets all three conditions, ask your account team.